**root-cause-capa: a recurrence stays in**

The root-cause-capa skill in Anthropic's Claude for Manufacturing plugin keeps a recurrence in the customer-facing version of an 8D problem-solving report. If the problem has happened before and the previous fix did not hold, the skill says the customer is entitled to know. It calls removing that history misrepresentation rather than redaction, and it describes the removal as the thing that ends a supplier relationship when it comes out later.